`budget_tokens` and `thinking.type: "enabled"` together make up manual extended thinking, the way to have Claude Haiku 4.5 think on the Claude API.

```
thinking.type: "enabled"
budget_tokens
```

The mode is called manual because the developer supplies the token budget. Adaptive thinking, where the model decides how much to think and effort steers that decision, is not used by Claude Haiku 4.5.